**Q: I'm maintaining an older Cowork plugin with files in `commands/`. Is it true that none of the frontmatter fields in those files are mandatory?**

That's true. In the schema given by Anthropic's create-cowork-plugin skill, a legacy command lives at `commands/command-name.md` as Markdown, the YAML frontmatter itself is optional, and all four of its fields are optional too. `description` is a brief text shown in `/help`, under 60 characters. `allowed-tools` is a string or array of tools the command can use. `model` overrides the model with `sonnet`, `opus` or `haiku`. `argument-hint` documents the expected arguments for autocomplete. The skill's example sets three of the four:

```yaml
---
description: Review code for security issues
allowed-tools: Read, Grep, Bash(git:*)
argument-hint: [file-path]
---
```